Why would an attempt to define an outcome come back with status 400 in Claude Managed Agents (beta)? In a session with async tools, that is the response when the session is at `requires_action`. The event in question is `user.define_outcome`. Had the session been `running` instead, the same event would have been held until the turn was over, which is the point that an outcome evaluation waits for as well.